The testing console for Wonda, Wondr Health's Claude-powered AI coach, was a Next.js application on Vercel. It gave Wondr's clinical and coaching teams direct access to test Wonda's responses without needing engineering support. Testing spanned six user personas, each built with realistic simulated metadata. Wondr's team ran 700+ questions through Wonda before any real participant met the coach.